**Run status values in the `types[]` filter**

Adding `workflow_run.status_running` and `workflow_run.status_idle` to `types[]` extends a Claude Managed Agents (beta) session event listing beyond `workflow_run.created` and `workflow_run.status_ended`. The shorter filter reveals which dynamic workflow runs are open, while the longer one also reveals which of them are idle. Read the newest status event of each open run, keeping in mind that a run may not have one yet. Two cautions apply: `workflow_run.status_running` is no proof that any thread is working, and a run that was paused after an interrupt might still appear as running.